`SELF_HOSTED_AGENT_PROXY_HOOKS_DIR` names the folder where Claude Code's self-hosted Agent Proxy finds its request hook, the `request` executable that can block or answer requests. To activate a new hook, point the variable at the new folder, or point the pod's mount at the new ConfigMap, and restart the proxy. In Kubernetes, restart by rolling out the changed pod spec and waiting for the rollout. If the proxy stays down longer than a runner's lease, the runner can exit and interrupt its sessions.